Exit code 0 from a Claude Code hook means that the hook has no objection. It is not an approval. Hooks are user-defined commands that Claude Code runs at lifecycle events, and `PreToolUse` is the event that fires before a tool call executes. When a `PreToolUse` hook exits 0, the tool call still passes through Claude Code's normal permission flow.